Marta runs infrastructure for a logistics company. She has just routed her team's Claude Code sessions through an in-house proxy and wants to tell her manager that every way out is now closed.

She can't say that yet. The self-hosted Agent Proxy, which is in public beta, leaves three groups of paths open around a session:

* Direct access to the Anthropic API, wherever the runner egress rule allows it. The egress rule is the network rule that blocks runner traffic that skips the proxy.
* The secret, environment and files of the runner, the process that starts the sessions.
* DNS, the cloud metadata server and, in Kubernetes, a pod's own node.

The proxy closes none of them. Marta plans for each one separately: she keeps the egress rule in place, limits what the runner holds, and blocks DNS and metadata.